A git error in a runner's log that mentions an `api.anthropic.com` address with `/git_proxy/` in it is the sign to look for when a session never starts in a Claude Code self-hosted environment (public beta for Team and Enterprise plans). It points to the Anthropic git proxy, the mode where git traffic goes through Anthropic. On runners launched with `--use-anthropic-git-proxy`, any session that Anthropic doesn't serve git for can't start.